Refund and cancellation workflows can be automated by a support team writing instructions in natural language. The resulting agents work autonomously across several tools, Shopify among them, and detailed reasoning accompanies their decisions so that staff can see and debug what the AI did. Anthropic's case study presents this as the first of three ways Claude is used at Kodif, a customer support automation platform.